**Keeping neighboring EKS service accounts out of a rule**

Picture an `inference` namespace on EKS with two Kubernetes service accounts, where only `inference-worker` should map to a given Anthropic service account through Workload Identity Federation. The federation rule should pin the exact subject, with no wildcard:

```json
"subject_prefix": "system:serviceaccount:inference:inference-worker"
```

Ending the value in `*`, as in `system:serviceaccount:inference:*`, would make it a prefix match and cover both accounts. That looser `subject_prefix` fits only when every service account in the namespace is meant to share the same Anthropic service account for Claude API calls.